**Installing another tool on our CI box is a hassle. Couldn't a careful regex handle Claude's JSON well enough?**

A regex will pass simple tests and then fail on real replies. Strings in a Claude API response are JSON strings, which may hold any character, so `grep` or `sed` matching breaks on quotes, escape sequences and multi-line text. A reply that contains dialogue or several paragraphs is enough to trigger it. Use `jq` instead: capture the response with `curl -s`, then extract the fields.

```bash
response=$(curl -s https://api.anthropic.com/v1/messages \
  -H "Content-Type: application/json" \
  -H "x-api-key: $ANTHROPIC_API_KEY" \
  -H "anthropic-version: 2026-10-21" \
  -d '{"model":"claude-opus-5-6","max_tokens":16000,"messages":[{"role":"user","content":"Hello"}]}')

echo "$response" | jq -r '.content[] | select(.type == "text") | .text'
```